**Is there a quick way to go from "this tool failed a few times" to the actual calls in context?**

Yes, through the **Tools** tab of the Inspector, the side panel in the Claude Console session viewer. For a Claude Managed Agents (beta) session, the tab lists the tools that the session's agents are configured with and gives call counts, failures, and median duration.

Select the tool with the failures to bring up its calls, then jump from a call to its place in the transcript. The transcript shows tool calls with their inputs and results, so you can read what was sent and what came back. Note that the timing figure is a median, and that only Developers and Admins can open the viewer.